On Monday morning a marketing director has three jobs: tidy a meeting recap, write a detailed quarterly report in a format she knows well, and work out a market entry plan that nobody has yet defined. She wants to match each job to the right model.

Anthropic's guidance for Claude Cowork, published July 16, 2026, sorts the work into three kinds. Claude Sonnet 5 is the right choice for everyday tasks a person would handle in quick passes, which fits the recap. Claude Opus is a dependable choice for deep work with a clear shape, where the end result is known, which fits the quarterly report. Claude Fable 5 is for the projects that feel most complex or ambiguous and may have been out of reach for prior models, which fits the market entry plan. Claude Sonnet 5 was the default at publication, and Claude Fable 5 must be selected.